**Q: An hour into a long coding session, we decided the agent should follow a new style rule. The system prompt seems locked. Are we stuck restarting?**

Possibly not. You're right that it's locked: in Claude Managed Agents (beta), the agent's configured `system` field (`System` in C# and Go, `system_` in Ruby) is fixed for the lifetime of the session, and a session update can't rewrite it.

What you can do is add to it. Sending a `system.message` event appends system-level guidance to a session that is already underway, which suits a new style rule. This works only on models that support the event, so confirm that your session's model does. If you need a different `system` value altogether, set it as an agent configuration override when you create a new session.